# Questions administrators ask about List User Activity counts

These answers concern `GET /v1/organizations/analytics/users`, the per-user activity endpoint for Claude Enterprise organizations, which requires an API key with the `read:analytics` scope.

**A member uploaded one PDF. Why does the file count show two?**
When code execution and file creation is on, an image or PDF uploaded to a chat often counts as two files in `chat_metrics.distinct_files_uploaded_count`. The field covers distinct files linked to the user, including images returned by Claude's tools during its work. Long pasted text usually counts as one file, and files that Claude delivers in Chat usually do not count.

**Why might the distinct connector count miss connectors a member used?**
`chat_metrics.distinct_connectors_used_count` counts distinct claude.ai connectors, but it skips any call whose connector could not be identified. It also skips every call from an organization with zero data retention.

**What makes a request count as tagged?**
`claude_apps_tagged_request_count` spans all products and counts the user's requests to Claude models that ran under a tag. Inside a project, the project must have a tag. Elsewhere, the chat or session must have one. The figure for a recent day can still grow.

**Can tagged requests be pulled for a whole quarter in one call?**
No. The field is null for ranges over 31 days. It is also null when rows are grouped, when the request filters by `rbac_group_id` or `project_id`, when tags aren't available to the organization, or when the counts can't be read.

**Where do accepted and rejected Claude Code edits appear?**
They are in `claude_code_metrics.tool_actions`, split across the file modification tools as `edit_tool`, `multi_edit_tool`, `notebook_edit_tool` and `write_tool`. Each one reports tool proposals as an `accepted_count` and a `rejected_count`.